Botify MCP, a plugin in the Claude marketplace that brings GEO and SEO data from Botify into Claude, lets users work with a Botify feature called AI Visibility. According to the plugin's listing, AI Visibility is used to see how a brand is cited by four AI services: ChatGPT, Gemini, Perplexity and Google AI Mode.